Two questions bother an operations lead who is adding several runbooks to a Claude Code plugin: how will Claude Code find them, and will every page of every runbook be read at once? The skill-development skill in Anthropic's plugin-dev plugin answers both under the name auto-discovery. Claude Code automatically discovers skills by scanning the plugin's `skills/` directory and finding subdirectories that contain `SKILL.md`.

Loading then happens in three stages:

- The skill's metadata, meaning its name and description, is always loaded.
- The SKILL.md body is loaded when the skill triggers.
- References and examples are loaded when needed.

For the operations lead, each runbook placed in its own subdirectory with a `SKILL.md` is picked up by the scan. Only its name and description are present all the time, while longer material in references/ and examples/ waits until it is needed.